**Q: I've got computer use working with an earlier model and want to move to Claude Fable 5.2. Do I need to change anything besides the model ID?**

That depends on your platform. Anthropic says that to use computer use with Claude Fable 5.2 (model ID `claude-fable-5-2`), you have to switch to this toolset:

```
computer_toolset_20260801
```

Amazon Bedrock is the exception, because it doesn't need that toolset. Claude Fable 5.2 is also available on the Claude API, Claude Platform on AWS, Google Cloud, and Microsoft Foundry, and Anthropic names no exception for those, so plan on switching to `computer_toolset_20260801` there.